**Q: I know the Canopy plan obsesses over the shared API contract. What else does it flag as easy to get wrong and important to get right?**

The Canopy build plan, a spec for a JIRA-like app in Anthropic's archived anthropics/riv2025-long-horizon-coding-agent-demo repository, keeps a list of "critical paths." Four of them go beyond the contract in shared/.

The first is the monorepo workspace setup, which must be done so that shared/ resolves correctly. The second is the database: the DynamoDB single-table design and its GSIs (global secondary indexes) should be right before any handlers are written. Third, drag and drop on the board is described as core UX and must be smooth. Finally, sprint state transitions need clear rules, since sprints move through being created, started and completed.